In code review at a music-licensing marketplace, a pull request adds a Python decorator that catches "too many requests" refusals, parses a wait time out of the response and repeats the call. It wraps every place where the app starts work on Claude Managed Agents (beta) through the Anthropic Python SDK, such as `client.beta.sessions.create`.

The decorator repeats something the Anthropic SDK already does. When a Managed Agents rate limit is exceeded, the API returns HTTP `429` with a `rate_limit_error` and a `retry-after` header, which states how many seconds to wait. The SDK reads that header and retries the request automatically, so calls made through it need no hand-written code to parse the wait time.

Hand-written handling belongs in code that bypasses the SDK. A script that sends raw HTTP requests to the Managed Agents endpoints has to read `retry-after` and wait for itself.